Server initialization, tool registration, runtime input validation and type-safe tool handlers are the needs that Anthropic's mcp-builder Node/TypeScript guide says one library covers. Initialization goes through the `McpServer` class, registration through the `registerTool` method, and validation through integration with Zod schemas. The library in question is the official MCP (Model Context Protocol) TypeScript SDK; the guide's account concerns v1, and new servers are directed to its v2 guide.